**Q: I ran `claude mcp add` with no scope flag. I assumed the server would be global, but my other repo doesn't have it. Bug?**

That is expected behavior. When you omit `--scope`, Claude Code adds the MCP (Model Context Protocol) server at local scope, which is the default. A local-scoped server loads in the one project where you ran the command, and it stays private to you. The definition does go into `~/.claude.json` in your home directory, which can make it look global, but Claude Code files it under that project's path. To have the server in all your projects, add it with `--scope user` instead.